An integration test at a greeting-card verse generator passes at noon and fails after lunch. It removes a test customer's record from Claude Platform, confirms the record is gone, and reuses the same customer ID on later generation requests.

The timing comes from how a deleted user profile behaves in the Claude API. After `DELETE /v1/user_profiles/{id}`, the user profile endpoints return `404` for that `uprof_` ID. Inference requests follow a different clock: those carrying the deleted ID can still succeed for up to about 10 minutes. Once that window passes, platforms that check the ID on every request reject them with a `400`.

A success shortly after the delete doesn't mean the ID is still usable. On every platform, stop sending a deleted ID, and give the test a freshly created profile for its later requests.